`POST /v1/user_profiles` is the Create User Profile endpoint, a beta endpoint of the Claude API. A platform calls it to register one of its end customers. The response is a `BetaUserProfile` object: its `type` is always `user_profile`, and its `id` is a unique identifier that begins with the prefix `uprof_`. That ID is the value the platform then sends on the requests it makes on behalf of the customer it registered.

```
POST /v1/user_profiles
```